**Q: Our parent company and our subsidiary each have their own Claude organization, and we share a Slack workspace. Can both organizations connect it to Claude Tag?**

No. A Slack workspace or Enterprise Grid pairs with only one Claude organization at a time, so the two of you should agree on which organization holds the pairing before anyone connects. The pairing is the link that lets `@Claude` run in that workspace. The limit runs in one direction only: a single Claude organization can connect multiple Slack workspaces to Claude Tag. If the wrong organization pairs first, an Owner there has to disconnect the workspace before the other organization can pair it, and Claude Tag refuses the new pairing until that happens.